An online tabletop role-playing service uses an AI game master for campaigns that go on for hundreds of turns. Its developer, planning to run each campaign as a session on Claude Managed Agents, has sketched a background job: count the tokens, write a "story so far" summary when the total gets high, and restart the conversation from that summary.

Managed Agents sessions already cover this need through context compaction, a built-in session feature. When a session approaches the maximum context, the API automatically condenses the session history so that the interaction can keep going. The token counter and the restart logic can be dropped.

The application creates the agent, starts a session that references it, and keeps sending players' moves as `user.message` events to that same session. Compaction is triggered by nearing the context limit, and the result is a condensed form of the earlier history.